A support ticket lands on the desk of Farid, a junior developer: customers who mistype their password end up staring at an empty page. He opens Claude Code in the terminal and starts typing "fix the bug". That wording leaves out everything the ticket told him. Anthropic's advice for Claude Code beginners is to be specific with requests, so a better prompt is:

```text
fix the login bug where users see a blank screen after entering wrong credentials
```

This version names the part of the application involved (login), the symptom (a blank screen) and the trigger (wrong credentials). Farid does not need special syntax to do this. He writes in natural language and includes the details he already has.